A delete endpoint was added to the Message Batches API on December 19, 2024. The Message Batches API is the Claude API feature for processing large batches of messages asynchronously. Another improvement followed on January 10, 2025, when Anthropic optimized the feature's support for prompt caching, the reuse of cached prompt content, in order to improve cache hit rate.